Priya runs a two-person company that sells scheduling software to dental offices. Her Claude integration went live a few weeks ago, and she has been guessing at its popularity by counting support emails that mention it. She wants real numbers before deciding whether to keep investing.

Her integration is listed in Anthropic's directory at claude.ai/directory, the catalog inside Claude where people find and add plugins and connectors. For anything listed there, whether a plugin or a connector, the usage figures are in the developer portal. Priya should open the developer portal and read them there instead of tallying emails.

The location depends on how the integration is distributed. Had she shared a plugin herself or only inside her own organization, its figures would be in Claude Code or on the plugin's page in claude.ai.